When a configuration change made by hand disappears a few hours later, the usual explanation is deployment automation writing its template back over the edit. A manual change therefore lasts only until the automation next applies, and a lasting repair has to be made in the template itself. This pattern is described in the investigation checklist for `incident-investigate`, a skill in Anthropic's claude-tag-oncall plugin for Claude Tag.